When Claude's Microsoft 365 connector refuses an Outlook email, or a PDF, MP4, Word, Excel, or PowerPoint file stored in OneDrive or SharePoint, the item may carry a Microsoft Purview label that the organization chose to block. A refusal also happens when the connector checks an item and can't work out its label. The behavior comes from sensitivity label blocking, available on Enterprise plans with some exceptions. It depends on what Microsoft reports, so a labeled file that Microsoft reports as having no label stays readable to Claude.